Five lines carry all the headline metrics in a growth pulse report. Revenue gets a value, a delta (its change) and a one-line channel breakdown. Leads gets a count, a delta and the top lead source. Win rate gets a percent and a delta. Ad return gets a multiple on spend plus cost per lead with its trend. Sentiment gets a score, a delta and a dispute or churn signal. Together they make up "The numbers" in the output template of the growth-pulse skill, part of Anthropic's Small Business plugin.